Whether desktop action would help the user is the first thing `claude-opus-5-6` assesses after receiving the computer use toolset (`computer_toolset_20260801`) on the Claude API. A positive assessment yields one or more action requests, sometimes preceded by a sentence of text, as in this excerpt:

```json
{
  "content": [
    { "type": "text", "text": "I'll open the web browser to find a picture of a cat." },
    {
      "type": "tool_use",
      "id": "toolu_01WkoTUvSHDzTBu2xnGk8Ep8",
      "name": "left_click",
      "toolset_name": "computer",
      "input": { "coordinate": [512, 742] }
    }
  ],
  "stop_reason": "tool_use"
}
```

The request is a member `tool_use` block, and the signal for it is `stop_reason: "tool_use"`.